A URL source is the part of a Claude API image block that refers to a picture already hosted online. It has two fields, `type: "url"` and `url`, the latter holding the address. Code that uses it reads no file and performs no base64 encoding. In the TypeScript SDK, the block goes in a user message's `content` array:

```typescript
content: [
  {
    type: "image",
    source: { type: "url", url: "https://example.com/image.png" },
  },
  { type: "text", text: "Describe this image" },
],
```